Already reaching a private Model Context Protocol (MCP) server from a Messages API app, and now hoping to use it in claude.ai too? That second use needs its own access and its own setup. The app runs on Claude Platform, where the feature is in research preview, while members working in claude.ai fall under Claude Enterprise, where the Anthropic account team handles access. Serving both products from one server takes an MCP tunnel for each.